Auction bidders asking a lot-description assistant about an item need an answer before the hammer falls. A normal-paced reply beats waiting for the quick lane to free up. The assistant calls Claude Opus 5.5 in fast mode with `speed: "fast"`, and the SDK's default is to wait and retry a `429` up to two times.

Falling back to standard speed takes three steps. Set `max_retries` (the Python SDK name) to `0` on the initial fast request so a rate limit error surfaces at once, catch that error, and resend without `speed: "fast"`.

Claude in Microsoft Foundry differs because the deployment sets the speed. There the first call goes to a `claude-opus-5-5-fast` deployment and the retry goes to a `claude-opus-5-5` deployment.

The fallback misses the prompt cache, and `max_retries` of `0` also stops retries for overloaded and internal server errors, which the code must then resend itself.